**Q: Trying to remove a connector from a channel in Claude Tag. The row has no menu. Bug?**

That's expected. In the **Claude's access** table on a channel's, workspace's, or the **Slack** page, the way to remove an item depends on its kind:

* **Connector:** the row has no menu. Select the row to open the connector's page, then change where it applies under **Assign access**.
* **Repository:** this row has no menu either. Where a repository applies is handled through the GitHub access configuration.
* **Plugin, skill, or domain:** if the row reads **Added here**, remove it with the row's menu.

You reach these pages from the **Channels** tab at `claude.ai/admin-settings/claude-tag`.